**Why to open a new terminal after a Claude Desktop install on Windows**

After you install Claude Desktop on Windows, a terminal you had open beforehand may not reflect the changes to your environment. Opening a fresh terminal window fixes this. The reason is that existing terminal sessions don't receive the change: only sessions started afterward pick up updates to PATH.